**I assumed my Server Card goes under `/.well-known/`. Is that the right place?**

That location belongs to a different document. An MCP server publishes its own Server Card, the static JSON description clients can read before connecting, at `<mcp-url>/server-card`: the server's MCP URL with `/server-card` appended. What lives under `/.well-known/` is the AI Catalog, at `/.well-known/ai-catalog.json`, which lets one domain list several cards.

With `example.com` as the domain and `/mcp` as a sample MCP path, the two addresses look like this:

```
https://example.com/mcp/server-card
https://example.com/.well-known/ai-catalog.json
```

The first describes one server, and the second is the domain's list of cards.